**Finding usage with and without an API key**

A null `api_key_id` in a report grouped by key marks usage that no API key authenticated. When filtering, that keyless usage can be included by passing an empty value, and an `apikey_...` ID brings in everything that key authenticated regardless of the identity credited with it. The filter that does both is `api_key_ids[]` on Get Token Usage By Dimension, a beta Claude API endpoint.

```
GET /v1/organizations/analytics/usage?starting_at=2026-03-01T00:00:00Z&api_key_ids[]=apikey_...&api_key_ids[]=&group_by[]=api_key_id
```